An operations lead keeps the list of tools her marketing team may use, and a colleague has asked to add a Claude plugin for reviewing LinkedIn ad campaigns. She needs to record who made it, what Anthropic has checked, and where it is filed. The plugin is LinkedIn Ads Optimizer – Automations.app, made by Automations.app, and its developer tier in the Claude marketplace is Verified. The marketplace defines that tier this way: "Verified plugins come from developers whose identity Anthropic has verified." The statement concerns the developer's identity, so she notes it in those terms. For the last column of her list, she copies the three categories under which the plugin appears: Marketing, APIs and Finances.